**Scrubbing text changes what is being measured**

Replacing a sentence with a placeholder is an edit to the conversation's bytes, and bytes are what the Claude API compares when deciding whether a `thinking` block from Claude Fable 5.1 or another preserved-thinking model is still valid. Results from scrubbed recordings would therefore not reflect the harness's real behavior. This is why request captures for preserved-thinking diagnosis stay unredacted and must be treated as the end users' actual conversations.